# A tour of the flow directory

An eval hill-climb, in which a Claude-powered app is changed and re-scored against a fixed eval round after round, leaves its work in a flow directory. This tour follows the files as they appear.

```
_state.json
baseline/
vN/change.md
vN/traces/<id>_rep<k>.json
```

**`baseline/` and `_state.json`.** The first measurement is of the app with nothing modified, covering every case in the eval at the chosen rep count (repetitions per prompt). Both locations record it, along with a fingerprint of the environment: model id, disabled tools, local patches or stubs, lockfile hash and repo commit.

At this stage the report builder, full or lite, can already be pointed at the directory. The full viewer will offer only the Evals and Transcripts tabs. Its Summary tab stays hidden while one variant is on disk (just `baseline/`, or no `_state.json` yet) and appears once a second variant exists.

**`vN/traces/`.** Trace files hold transcript text. Images and other binaries are written to separate sidecar files, with a markdown reference left where they occurred in the turn: `![](<path from flow root>)` for an image, a link for any other type. The report then shows a thumbnail, and the real file remains openable. Raw base64 would inflate the trace and display as noise. A placeholder such as `<[binary: 12kB]>` is reserved for payloads not worth keeping.

**`vN/change.md`.** The analyzer, a subagent that studies train-split transcripts, returns a proposed change and a brief rationale naming the traces behind it. That rationale is saved here. To find those traces, the analyzer scans scores and may sort by the target metric, contrast low and high scorers, correlate metrics or spot cases that have stayed flat across rounds.